Priya runs IT for a logistics company on Claude Enterprise. Every Monday she receives a list of new hires and wants a script to place each of them in the right team grouping instead of handling names one at a time.

The Claude API has an endpoint for this: Add RBAC Group Member. It adds one User to an RBAC Group and is called like this:

```
POST /v1/organizations/rbac_groups/{rbac_group_id}/members
```

Her script fills in the group's ID in the path and sends the User's ID as `user_id` in the JSON body, making one request per person. The endpoint belongs to the RBAC Groups API, which only Claude Enterprise organizations can use. It also cannot change groups that an identity provider provisioned (source type `"scim"`), so her script should target other groups.